For an internal help page, a front-end developer is sketching a table that shows colleagues which roles exist in their Claude organization and what each is for. He needs to know which columns he can fill from real data.

The List Compliance Roles endpoint of the Claude Compliance API (`GET /v1/compliance/organizations/{org_uuid}/roles`) supplies them. Every role object in the response's `data` array has five fields: `id`, `name`, `description`, `created_at` and `updated_at`. `name` is the role name and `description` is the role description, both strings:

```json
{
  "id": "rbac_role_01SGBg3kEnZrdsVR2QmyJbvD",
  "created_at": "2025-03-12T18:22:41.123456Z",
  "description": "Full administrative access to organization settings and members",
  "name": "Organization Admin",
  "updated_at": "2025-03-14T09:05:17.456789Z"
}
```

He uses `name` for the first column and `description` for the second. Date columns need a blank state, since `created_at` and `updated_at` can each be null.